Hotel managers ask an assistant built on Claude Fable 5.2 to rework a season of room rates, then see nothing while it makes one tool call after another. Its developer has three options for more user-facing updates during long turns.

The first lives in the harness, the code that runs the agent loop: after several silent tool-calling steps, append a reminder as a turn-scoped system message (`clear_at: "next_user_message"`, beta, header `mid-conversation-system-clear-at-2026-08-21`). This needs a platform with mid-conversation system messages.

The second is system prompt text asking for an opening line, brief updates and a closing recap. It combines with the reminder.

The third replaces the reminder when the harness can't add one or the platform lacks those messages:

```text
Every few tool calls, give the user a one-line update on where things stand.
```

System prompt changes belong in new conversations only.